Developers who start a Claude Platform project with a highly capable model (the capability-first approach) have three suitable choices: Claude Opus 5.6, Claude Fable 5.2, and, for organizations verified through Anthropic's verification programs, Claude Mythos 5.2. One behavior is common to all three models, whichever is picked: each runs with adaptive thinking always on.